**Q: I assumed `message.Content` in the Anthropic Go SDK was just the reply string. How do I get Claude's text out of it?**

`message.Content` is a list of content blocks, and blocks come in different kinds. Loop over the blocks of the message returned by `client.Messages.New`, and call `.AsAny()` to convert each one to its concrete type:

```go
for _, block := range message.Content {
	if textBlock, ok := block.AsAny().(anthropic.TextBlock); ok {
		fmt.Println(textBlock.Text)
	}
}
```

When a Claude API response may hold several variants, for example text alongside a tool call, a type switch separates them:

```go
for _, block := range message.Content {
	switch block := block.AsAny().(type) {
	case anthropic.TextBlock:
		println(block.Text)
	case anthropic.ToolUseBlock:
		println(block.Name)
	}
}
```